Before an MCP client sends any `events/*` request, it has to know that the server supports event subscriptions. It finds out by looking for the key `io.modelcontextprotocol/events` under `extensions` in the server's capabilities:

```jsonc
"capabilities": {"extensions": {"io.modelcontextprotocol/events": {"listChanged": true}}}
```

SEP-3415, the Final Events extension proposal dated 2026-10-05 and written for Model Context Protocol revision `2026-07-28` and later, places this advertisement in the capabilities that the server returns from `server/discover`.